`client.beta.memory_stores.create(name=..., description=...)` makes a new memory store, the workspace-scoped set of cross-session text documents in Claude Managed Agents (public beta). The object it returns in Python has an `id` starting with `memstore_`. The agent is given the `description` so that it knows what the store holds, so the text should be written for the model and not for human readers.

```python
store = client.beta.memory_stores.create(
    name="Project Notes",
    description="Decisions and background for the current project.",
)
print(store.id)  # memstore_...
```